Open chats in the Claude Code VS Code extension restart after the user signs in to an organization managed in Anthropic's Enterprise Admin Console. Version 2.1.336 changed this restart so that it does not wait for background tasks. The extension shows a notice that names the tasks that stopped.